Nobody at Wen's logistics firm can predict what the next request to the internal assistant will be. One dispatcher asks about a delayed shipment, an accountant wants an invoice, and someone else needs a calendar slot. Wen's workaround was to attach every integration to every conversation, just in case.

For a general-purpose agent like this, where the user's intent isn't known upfront, dynamic server management in the Model Context Protocol (MCP) works especially well. The term means that the host application connects to MCP servers on demand, drawing on a registry of available servers, in place of connecting to all of them at startup.

Wen would pick a minimal set of always-on servers that the agent starts with. The rest stay in the registry with high-level descriptions, and the agent connects them as the conversation shows they are needed, such as the invoicing server when the accountant asks her question.